**Handling `thread_continue_in_flight`**

The `error_code` `thread_continue_in_flight` (status 400) means that another continue request on the same message thread is still running. Message threads are a Claude Messages API beta, enabled with the header `message-threads-2026-08-12`, in which the server keeps a conversation briefly and clients send only new messages. There are two ways out. One is to wait until the other request finishes and then use its response `id` as `previous_message_id`. The other is to replay the full conversation in a new request carrying `"thread": {"type": "create"}`.